# Worked Example: Building Thread Requests for One Session

A developer is working with the Claude API's beta sessions API and wants to see a session's threads, stream the events of one of them, and archive it afterwards. For illustration, the session identifier is written as `S1` and the thread identifier as `T1`; these are stand-ins and do not show what real identifiers look like.

**Step 1: list the threads.** List Session Threads has the template `GET /v1/sessions/{session_id}/threads`. Only the session placeholder has to be filled in:

```
GET /v1/sessions/S1/threads
```

**Step 2: stream one thread's events.** Stream Session Thread Events is `GET /v1/sessions/{session_id}/threads/{thread_id}/stream`. This time both placeholders are replaced:

```
GET /v1/sessions/S1/threads/T1/stream
```

**Step 3: archive the thread.** Archive Session Thread is `POST /v1/sessions/{session_id}/threads/{thread_id}/archive`. The developer changes the last segment from `stream` to `archive` and also switches the method from GET to POST:

```
POST /v1/sessions/S1/threads/T1/archive
```

Suppose the developer also wants to reason about how many tokens thread `T1` has consumed. The Managed Agents object that describes this is `BetaManagedAgentsSessionThreadUsage`, which holds a session thread's cumulative token usage across all turns. If `T1` has gone through three turns, the object covers the three together, and its scope is that one thread.